**Repeating Set Up Slack Channel**

Set Up Slack Channel, the beta Claude API endpoint `POST /v1/organizations/claude_tag/slack_channels`, can be sent more than once for the same Slack channel. When the channel is already set up for Claude Tag, the endpoint returns the existing channel. How the channel came to be set up makes no difference: it may have happened in claude.ai, through Claude's first use in the channel, or through an earlier request to the endpoint.